# How to Look Up Claude Models and Read Their Tool and Thinking Support

These steps use the Models API, part of the Claude API, and two of the capability objects that it defines.

1. **List the models.** Call the List Models endpoint to see which models are available.

   ```
   GET /v1/models
   ```

2. **Fetch one model.** Call Get a Model with a model's ID in the path to get that specific model.

   ```
   GET /v1/models/{model_id}
   ```

3. **Interpret server tool support.** `ServerToolsCapability` covers web search and code execution. Alongside a `supported` boolean it has one entry per tool, named `web_search` and `code_execution`. Treat a true entry as meaning that the model supports at least one version of the tool. It does not promise support for every version.

4. **Interpret thinking support.** `ThinkingCapability` pairs a `supported` boolean with a `types` field. That field is a `ThinkingTypes` object with four keys, as in this illustration, whose values describe no particular model:

   ```json
   {
     "supported": true,
     "types": {
       "adaptive": { "supported": true },
       "between_tools": { "supported": true },
       "disabled": { "supported": true },
       "enabled": { "supported": false }
     }
   }
   ```

5. **Match the key to the kind of thinking wanted.** To leave the choice of whether and how much to think with the model, check `adaptive`, which reports acceptance of thinking type 'adaptive'. To use extended thinking with a `budget_tokens` figure that the caller sets, check `enabled`, which reports acceptance of thinking type 'enabled'. A model described by the illustration above would accept the first and not the second.